**The "Payment Processing" example category**

"Payment Processing" is the business-logic example of a custom category shown in the Claude Code Security Reviewer Action's documentation. Business-logic categories add domain-specific vulnerabilities to the action's security audit. The example checks for transaction replay vulnerabilities, currency conversion manipulation, and refund process bypass, each written as one bullet under a bold header.

```
**Payment Processing:**
- Transaction replay vulnerabilities
- Currency conversion manipulation
- Refund process bypass
```